The Semrush Skills - Automations.app plugin in the Claude marketplace shows six skills under "What's included" on its listing. They are `semrush-api-budget-review`, `semrush-backlink-audit`, `semrush-backlink-gap`, `semrush-keyword-gap`, `semrush-keyword-research` and `semrush-on-page-opportunities`. Every name begins with the prefix `semrush-`, and each one is followed on the listing by a one-sentence description of the Semrush planning, review or prioritization task it handles.